**Surely every Claude Managed Agents resource supports both a soft and a hard removal? I planned a generic `remove(resource, hard)` helper.**

Only five resource types offer both, so the helper needs a lookup by type. The beta SDK methods fall into four groups:

| Removal methods | Resources |
| --- | --- |
| `archive` only | agents, session threads, deployments |
| `delete` only | session resources, memories |
| `delete` and `archive` | environments, sessions, vaults, credentials, memory stores |
| neither | memory versions, which have `redact` |

Be careful about labelling `archive` as "soft". Archiving an agent is permanent: the agent becomes read-only, new sessions cannot reference it, and no unarchive exists. A helper that presents it as reversible would mislead whoever calls it.